Noor's mobile team has enough `release-` channels in Slack, and she wants Claude to stop joining new ones. Her plan is to delete that entry from the admin settings and assume the existing channels carry on unchanged.

In Claude Tag, the deletion does more than that. Removing a pattern row from the **Auto-join channels** table also detaches the row's bundles, and with them the environment that the pattern's rule sets. Bundles belong to the organization, hold credentials, and attach in every matching channel Claude is in. An environment supplies a session's setup script, environment variables, and network access level.

Before removing `release-*`, Noor should look at which bundles the row carries, since it will no longer attach them in matching channels. The table is on the **Advanced** tab of the **Slack** page or workspace page, and editing it needs an Owner of the Claude organization.